**Claude as both modeler and reviewer**

In the "Image to CAD" example app, which builds a 3D model from an image of a metal part, Claude is called for two different jobs. It first uses the CadQuery library to model and render the part, acting as the Producer that creates output. It is later asked to check the rendering against the user's original image, which is the grading step. Together these two jobs form an instance of the evaluator-optimizer workflow pattern.